**`--permission-prompts` in Claude Code print mode**

`--permission-prompts` sets who answers permission prompts in print mode, the non-interactive mode that Claude Code enters with `-p`. Its default value is `host`, under which Claude Code sends prompts to the Agent SDK host or to the MCP tool named by `--permission-prompt-tool`. The other value is `none`, meant for cases where nobody can answer. With `none`, Claude Code denies the prompts instead of sending them on:

```bash
claude -p --permission-prompts none "query"
```